**Checklist wanted: turning the CloudFormation role definitions for EFS storage into roles I create myself.**

For Enterprise Frontier Safeguards (EFS, beta) customer-owned storage on Amazon S3, handle the two policies of each IAM role differently.

1. Copy the role's whole trust policy from your CloudFormation template.
2. In it, set the external ID to the value shown by the **Your own tooling** option in the Claude Console's **Create in AWS** step. Every other part of the trust policy stays untouched.
3. Copy the role's permissions. For the `transcripts` and `review` roles, look in `TranscriptsRolePolicy` and `ReviewRolePolicy`.
4. Replace the template's references in the permissions with your own values, including your region and your KMS key's ARN.

Compare the results with the template afterward, because **Test setup** reads neither policy.